**Is a version header needed to fetch a federation rule?**

A request that retrieves a workload identity federation rule by ID from the Claude API may send a version header or leave it out, because Get Federation Rule (`GET /v1/organizations/federation_rules/{federation_rule_id}`) treats it as optional. The credential, an `org:admin` OAuth access token rather than an Admin API key, cannot be left out. The endpoint's sample request does send the version, using `2026-10-21` as the value, in the header named `anthropic-version`.